**`external_keys.validate`: success and failure results**

`client.organization.external_keys.validate("ekey_<id>")` checks a customer-managed encryption key (CMEK) that has been registered on Claude Platform, matching **Verify** in the Claude Console. It is the middle Admin API call, after create and before attach. In the Python SDK:

```python
client = anthropic.Anthropic()

validation = client.organization.external_keys.validate("ekey_<id>")
print(validation.status, validation.error)
```

The response type is `external_key_validation`. A pass gives `status` of `success` with a null `error`; otherwise `status` is `failure` and `error` explains why.